**The whole Claude Science allowlist, before and after**

When an organization changes its network allowlist for the standalone Claude Science desktop app, the Compliance API reports the full saved list on both sides of the change, built-in domains together with custom ones. Hostnames are written in lowercase, and any of them can optionally begin with `*.`. Comparing the two arrays shows which hosts were added or dropped. They arrive as `previous_value` and `current_value` on the `claude_science_network_allowlist_changed` update inside a `ClaudeOrganizationSettingsUpdated` activity from `GET /v1/compliance/activities`.